**Q: Under what exact condition does the Google Cloud client complain about configuration for workspaces? And are any paths exempt?**

An SDK client for Claude Models on Google Cloud (Anthropic managed) raises an error when it has neither a workspace ID nor a base URL. The workspace ID comes from `ANTHROPIC_GOOGLE_CLOUD_WORKSPACE_ID` or a constructor value, and the base URL from `ANTHROPIC_GOOGLE_CLOUD_BASE_URL`. Having either one avoids the error.

Two groups of routes don't need the workspace ID: organization-level routes, whose paths start with `/v1/organizations/`, and user profile routes at `/v1/user_profiles`. The ID itself begins with `wrkspc_` and is listed in the Claude Console under Settings > Workspaces. These clients are in beta.